**How many container images make up the MCP tunnel stack? I see a setup component, `mcp-proxy`, and a client, so three?**

There are two images. In the Claude Enterprise MCP tunnel stack, `tunnel-client` is one image and `tunnel-gateway` is the other. The `tunnel-gateway` image does two jobs: it runs the setup component, and it runs `mcp-proxy`, which is the stack's own proxy and is separate from any forward proxy on your network.

This matters when a forward proxy intercepts TLS. If the setup component's connections are inspected, the image that needs the forward proxy's certificate authority (CA) is `tunnel-gateway`. If the tunnel client's connections are inspected, the image to rebuild is `tunnel-client`.